**`registerAppTool` and `registerAppResource`**

`registerAppTool` and `registerAppResource` are server helpers in the JavaScript MCP Apps SDK, which adds interactive UI to MCP servers used with Claude. They wrap the MCP SDK's own `registerTool` and `registerResource` respectively, and they fill in the UI metadata for the developer. Both come from the package's `/server` entry point, along with the `RESOURCE_MIME_TYPE` constant:

```js
import { registerAppTool, registerAppResource, RESOURCE_MIME_TYPE } from '@modelcontextprotocol/ext-apps/server';
```